The Claude SDK tool runner assembles an on-demand compaction request (beta `compact-2026-09-04`) from its own parameters, minus a few. It omits `context_management`, and it can't compact while that field has a compaction edit, so use one kind of compaction per runner. It also omits the output controls that the API rejects on a summarization call (`stop_sequences`, `output_config.format`, and a `tool_choice` of type `any` or `tool`) and sends them again on later requests. Should one of those controls cause a 400 on the compaction request, upgrade to the latest SDK version.